# Data controls for Claude on Google Cloud's Agent Platform

An organization that uses Claude on Google Cloud's Agent Platform and has proved ownership of a Google Cloud project has one settings object for that project, `BetaGoogleManagedProjectDataControls`. The Claude API exposes it through a beta endpoint, Get Google-Managed Project Data Controls. Reading and updating are allowed; creating and deleting are not, so three proved projects mean three objects.

Two controls live inside the object. The first, `cmek`, is the customer-managed encryption key control, which refers to a key kept in your own Google Cloud KMS. The second, `storage`, is the customer-owned storage control, which refers to your own Cloud Storage bucket. Storage has type `disabled` when it is off and holds no buckets, and type `enabled` once at least one region has a bucket.

Both controls draw their scope in the same way. Each covers the project's requests that name no user profile. The key control also covers requests naming a user profile that has no key of its own for the project, and the storage control likewise covers requests naming a profile that has no bucket of its own for the project.

Neither control is a single project-wide value: keys and buckets are set region by region. The Google endpoint that receives a request decides its region. The US multi-region endpoint and the regional endpoint of any location beginning with `us-` count as `us`. The EU multi-region endpoint and the regional endpoint of any location beginning with `europe-` count as `eu`. The `asia-southeast1` regional endpoint is `sg`. The global endpoint is `global`, wherever Google ends up serving the request. Anthropic may add regions to this list.